Turning off raw API body capture or detailed tracing through Claude Code server-managed settings happens without a prompt to the user. A falsy value like `false` or `0` can only disable those features, so Claude Code skips the approval dialog for it. Any non-empty value that isn't falsy does need the user's approval. The two variables judged this way are `OTEL_LOG_RAW_API_BODIES` and `ENABLE_BETA_TRACING_DETAILED`. Server-managed settings are the configuration that Owners on Claude for Teams and Claude for Enterprise plans set in the claude.ai console.